**`docker compose run --rm -T setup renew-cert`**

This command renews the server certificate of a Claude Enterprise MCP tunnel on Docker Compose once 30 days or less remain, a window set with `--renew-before=720h`. Replace the path with your deployment directory, and run the command one time by hand before putting it on a schedule.

```bash
cd /path/to/mcp-tunnel && docker compose run --rm -T setup renew-cert --output=dir:/data --renew-before=720h
```

A new install logs `server certificate not yet due for renewal; skipping`.